**`503` as a sign of rewritten pod addresses**

A `503` error on every request through the egress gateway of self-hosted Claude Managed Agents, on Kubernetes, probably points to the cluster's network rewriting pods' addresses. kube-proxy does this when run with its `--masquerade-all` option. The rewriting matters because the gateway, a proxy named `cma-egress`, distinguishes one sandbox from another by the address of its pod. Those addresses must therefore arrive at the gateway as they are.